**Locating Anthropic's advisor plugin in Cowork**

An advisor who wants Claude's skills for estate and tax briefs or post-meeting follow-up, or its connectors to services like Envestnet and Orion, should open the plugin browser in Cowork. Anthropic's changelog names that browser as the place to look for the plugin that bundles these skills and connectors. The plugin to look for there is Claude for Financial Advisors.